`costBasisGetStatus` is the GraphQL query that the tres-cost-basis skill, part of the TRES Finance plugin for Claude Code, uses to fetch the state of the cost basis calculation:

```graphql
query CostBasisGetStatus {
  costBasisGetStatus {
    status
    firstStartedAt
    lastFinishedAt
    updatedAt
  }
}
```

It returns four fields: `status`, `firstStartedAt`, `lastFinishedAt` and `updatedAt`. The `status` field holds `DONE`, `IN_PROGRESS` or `ITEM_NOT_FOUND`, and the last value means the organization has never calculated cost basis.